# Choosing a schema and key names for a Claude Desktop bootstrap response

A bootstrap server returns per-user configuration to Claude Desktop over HTTPS. The keys it may set are defined by two JSON Schemas under `/third-party/claude-desktop/schemas/`. Each is refreshed with every release and generated from the same source as the configuration reference.

**Which format?**

| Schema | Shape | Status |
| - | - | - |
| `bootstrap-config-v2.schema.json` | Nested, with a discriminated `inference` object | Recommended |
| `bootstrap-config-v1.schema.json` | Flat, with managed-configuration key names at the top level | Accepted |

Either format works with the app. Pick v2 when you want the recommended shape, and v1 when you want the response to mirror the names in the configuration reference.

**Earlier or newer names?** Four keys appear in the v1 schema under their earlier names: `coworkEgressAllowedHosts`, `coworkSessionRetentionDays`, `coworkVmDiskSizeGB`, and `coworkVmIpv6Enabled`. From Claude Desktop 19.28495.0 onward, the newer names of those four are accepted as well. Devices on an older release need the earlier names. Two further renamed keys, which concern endpoint detection and response (EDR), are absent from the bootstrap schemas.

**Will a given device read a given key?** Check the key's `x-availableInVersion` annotation. Every configuration key in both schemas has one, and it names the first Claude Desktop release that reads the key.

**One response, or one per version?** The bootstrap request's `User-Agent` header contains `Claude/<version>`, so a server that needs to can tailor its answer to the calling release.

**How do I check the template?** Point it at the chosen schema: `"$schema"` in JSON, or `# yaml-language-server: $schema=…` in YAML. Both give autocomplete and validation.